The K–2 science lesson in the `k12-lesson-plan-creation` skill of Anthropic's anthropics/k12-teacher-skills repository is headed "Concrete Phenomena, Teacher-Facilitated Sensemaking" and has five phases in a fixed order. Launch Phenomenon takes 5–10 minutes, Investigation 15–20 minutes, Sensemaking Discussion 10 minutes, Model/Representation 5–10 minutes, and the Exit Ticket 3–5 minutes.